**Claude Fable 5.2 versus Claude Fable 5.1 on reviewing finished work**

Claude Fable 5.2 was observed by Anthropic, in an agentic coding product, starting subagents to review its own work. This happened at higher effort levels such as `xhigh` and `max`, where effort is the parameter that controls thinking depth. On the same tasks, Claude Fable 5.1 showed no such behavior. The difference affects budgets, because subagents can make up a large part of a session's cost.